**Q: A repo I cloned sets `ANTHROPIC_CUSTOM_HEADERS` in its project settings, and Claude Code wants my approval. Why?**

The approval depends on where the value comes from and which headers it sets. Claude Code 2.1.251 (August 28, 2026) changed `ANTHROPIC_CUSTOM_HEADERS` to require approval when it comes from managed or project settings and sets a credential, org/tenant, routing, or API-behavior header. `Authorization` and `Host` are two examples of such headers. Look at the value in the repository's project settings to see which header it sets before you approve.